`ffmpeg` converts a mono raw PCM file captured from the Zoom Video SDK for Windows into WAV, as shown in the Zoom plugin's Raw Audio Capture example. The command reads `audio.pcm` and writes `output.wav`. Its flags describe the audio: `-f s16le` for signed 16-bit little-endian PCM, `-ar 32000` for a 32000 Hz sample rate and `-ac 1` for mono.

```cmd
ffmpeg -f s16le -ar 32000 -ac 1 -i audio.pcm output.wav
```